**Pre-flight checklist for a Claude Managed Agents create-session request**

Run through these items before sending the request that creates a session (an agent instance within an environment). Claude Managed Agents is in beta under the header `managed-agents-2026-04-01`.

1. **Will this session ever need a spending cap?** If so, include `budget` (`Budget` in C# and Go) now. The object is optional, but a session that begins without one cannot acquire one afterward. A budget that was attached at creation can later be changed or removed.

2. **Is the amount in cents, and quoted?** `max_list_cost.amount` is a whole number of US cents in string form, which keeps floating-point rounding out of it. Write `"500"` for $5 and `"125"` for $1.25.

3. **Do the agent's MCP tools require authentication?** Reference the vault that stores the OAuth credentials by passing `vault_ids`, for example `vault_ids=[vault.id]` in Python. Java writes `vaultIds`, PHP `vaultIDs`, C# `VaultIds` and Go `VaultIDs`.

4. **Should the agent stay responsive while its tools run?** Set `async_tools` to the object `{"type": "enabled"}`. The name is `asyncTools` in Java and PHP and `AsyncTools` in C# and Go. Confirm first that the client is ready, because the option alters how it answers tool calls.

5. **Is something going to send the first task?** Leaving out `initial_events` (`initialEvents` in Java and PHP, `InitialEvents` in C# and Go) registers the session and nothing more; work waits until events arrive. The environment's sandbox begins provisioning immediately regardless, so the first tool call does not have to wait on it.

6. **Is the target Amazon Bedrock?** There, most session samples need changes and some session features don't apply.